A Linux administrator planned to mirror a developer's whole Claude data folder to a new machine with one command. For Claude Desktop on third-party (3P), the application-data directory is copied without these items:

* `ccd-session-secrets/`, `spaces-present/*/*/link-key`, `ccd-environment-config.json`, and `cowork-enabled-cli-ops.json`, which the app creates again when needed
* `plugin-mcp-auth/` and `connectors/*/plugin-mcp/`, which on Windows and Linux hold sign-ins to plugin servers; the user signs in to those servers again
* Any `host-creds-*.json` file, which an earlier version can leave behind
* Any `reset-app-data` file, which makes the app delete the user's chats and other data at its next launch

She adds these as exclusions. Had any slipped through, she would quit Claude Desktop on the new device and then delete them.